Tom, a product director at a retail chain, has three proposals on his desk: put every instruction in one large prompt, build a set of specialist helper agents, or run one agent that loads know-how as it goes. He wants evidence from real deployments.

Anthropic's Applied AI team reported such comparisons in the October 22, 2026 Claude Platform article "Building agents: When to fold subagents into your main agent loop." The team found a pattern of enterprise deployments that benefited from folding routers, planners, and domain subagents (agents with their own context window, tools, and instructions) into the main agent loop. Across several enterprise deployments, a single agent with skills frequently outperformed both the one-prompt-for-everything design and the subagent design on quality, often at lower cost and latency per task. A skill here is context that the agent sees as a short description and loads fully only when needed.